**Q: Small jobs shouldn't need a whole fleet of agents. How do I draw the line between "handle it yourself" and "fan it out" in Claude Managed Agents?**

Write the line into the system prompt. With dynamic workflows enabled, the agent determines when to start a workflow run (a background program that runs many agents), and your prompt guides that choice. State both sides, as this prompt for a contract-review agent on `claude-opus-5-6` does:

```text
You review contracts. When you're asked to review more than a few contracts, start a workflow run that reads them in parallel and combines the findings. Review one or two contracts yourself, without a run.
```

For your own domain, name the large tasks that warrant a run and the small ones that don't. Every agent in a run uses tokens. The feature is in beta and uses the `multiagent_20261001` type, which Amazon Bedrock lacks.